Security researchers who find and report potential vulnerabilities in good faith are doing work that Anthropic says it appreciates. The company's stated top priority is keeping its systems and user data secure. For people who want to contribute by reporting a security vulnerability, the document Anthropic asks them to read is its Responsible Disclosure Policy.